One access key refused to be cancelled. The admin at a freight-container leasing firm had shut down a breached link between Claude and the fleet-inventory server, then saw one cancellation end in an error, and now needs to know who should hear about it.

The link is an MCP tunnel in Claude Enterprise, and the contact for reporting its compromise is your Anthropic account team. The report should mention any revoke that failed.

Failed revokes matter because archiving a tunnel doesn't revoke its tokens. The Owner revokes each one separately under **Setup tokens** and **Connect tokens** on the archived tunnel, a step that is skipped for a tunnel whose banner said "This is a beta tunnel." When a revoke fails, the Owner tells the engineer. Notifying Anthropic comes after the connectors are removed and before the stored credentials are deleted.